Looking up slots, orders, coupons or contacts in a quinbook ticketing system is a reading task, and each of those four record types has read tools available to Claude. Those tools come from an MCP server that exposes the quinbook API, listed in the Claude marketplace under the name Quinbook.